**`/mcp`, `/` or something else at the end of a tunneled URL**

`/mcp` is right for a FastMCP server using the `streamable-http` transport, but it isn't a rule for every Model Context Protocol (MCP) server: some serve at `/`, and some at a path of their own. The server's documentation gives the answer. The path varies by server because of how MCP tunnels on Claude Platform (research preview) work: the tunnel's proxy, which routes requests inside your network, forwards the path untouched.